A bedtime-story generator uses one agent for plot and another for rhymes. Its developer assumed each run's conversation vanished once the story was delivered, and built a habit of saving odd outputs immediately in case they were gone by morning.

The hurry is unnecessary. Sessions in Claude Managed Agents (beta, header `managed-agents-2026-04-01`) are stateful resources, and their transcripts persist until you delete them. An older run's rhyme agent can be reviewed by listing its session thread's past events with the Python SDK's `client.beta.sessions.threads.events.list(thread.id, session_id=session.id)`. Removing transcripts is a step the developer has to take.

Retention status matches this design: Managed Agents, session threads included, is not eligible for zero data retention (ZDR). The single exception is self-hosted Managed Agents under Legacy ZDR.